`anthropic_organization_user` and `anthropic_organization_users` are data sources in the Anthropic Terraform provider (in beta). Using either of them causes Terraform to store members' names, emails, and roles in state, the plain-text record that Terraform keeps for a configuration. These member details are added to what state already holds for organization resources, such as the layout of workspaces and service accounts.